A gym manager doubled how often members get emailed and now worries that people are leaving the list faster than they join. He also wants to know whether the emails bring in sign-ups and money.

The marketing plugin in Anthropic's knowledge-work-plugins repository has a `performance-report` skill whose email table covers each concern. Unsubscribe rate is unsubscribes / emails delivered, benchmarked under 0.5%, and it shows content-audience fit and frequency tolerance, which is exactly his worry. List growth rate is (new subscribers - unsubscribes) / total list, with a benchmark of 2-5% monthly. Conversion rate is conversions / emails delivered, benchmarked at 1-5%, and measures end-to-end email effectiveness.

Revenue per email is total revenue / emails sent. For that metric the skill lists the benchmark as "Varies", so it gives him no fixed range to compare against.